Event deltas, which preview a Claude Managed Agents (beta) response while the model generates it, depend on when the stream connection was opened. A connection established after a model request started gets no deltas for that in-flight event. This Python example opens the stream with previews enabled first and sends the user message from inside it:

```python
with client.beta.sessions.events.stream(
    session.id, event_deltas=["agent.message"]
) as stream:
    client.beta.sessions.events.send(
        session.id,
        events=[
            {
                "type": "user.message",
                "content": [
                    {"type": "text", "text": "Describe the repo in one sentence."}
                ],
            },
        ],
    )
```